**Q: We're putting Anthropic Sandbox Runtime's srt-proxy behind another proxy with `--parent-proxy`. What does that parent have to take care of, and what can it see?**

The parent must block private addresses. `srt-proxy` hands it the host's name without resolving or checking that name, so the job falls to the parent. Certificates are verified on both hops, which means `NODE_EXTRA_CA_CERTS` must hold any private authority the parent uses, whether for its own listener or to decrypt traffic. As for visibility, a parent that decrypts sees the credentials supplied by the decider, the separate process that rules on each request and can attach a credential to it. Those credentials are applied before the request leaves through the parent.